`model` tells a Claude request which model to use, and the two Google Cloud offerings look for it in different places. Claude Models on Google Cloud (Anthropic managed) follows the Claude API and reads it from the request body:

```json
"model": "claude-haiku-4-5-20251001"
```

Claude Models on Google Cloud (Google managed) takes it from the URL instead, where the model fills the `{model}` placeholder in this part of the path:

```text
.../publishers/anthropic/models/{model}
```